**claude /doctor and claude /bug**

`claude /doctor` runs diagnostics and `claude /bug` reports bugs. Anthropic's `claude-code-monitoring-guide` troubleshooting guide names both for Claude Code issues that its own solutions do not resolve.

```bash
claude /doctor
claude /bug
```

The guide also points to the official Claude Code Troubleshooting documentation and the Claude Code GitHub Issues. For telemetry-specific issues it adds three actions: review the OpenTelemetry (OTEL) collector logs, check Prometheus targets at http://localhost:9090/targets, and verify the organization's firewall rules.